The Zoom plugin's Video SDK troubleshooting guide for React Native (anthropics/knowledge-work-plugins) covers the case where the React Native CLI does not detect the Android SDK or adb, the Android Debug Bridge tool. It says to add `android/local.properties` containing a valid `sdk.dir`. It also says to ensure that `ANDROID_HOME`, `ANDROID_SDK_ROOT` and PATH, with `platform-tools` included, are set in the shell that runs this command:

```
react-native run-android
```